`https://platform.claude.com/workspaces/default/agents/sessions/` is the prefix of the trace link for a Claude Managed Agents session (beta `managed-agents-2026-04-01`). Appending the ID of a created session completes the link:

```
https://platform.claude.com/workspaces/default/agents/sessions/sesn_abc123
```

The `default` segment is correct when the API key is in the Default workspace. If the key is in any other workspace, that workspace's ID replaces `default`, while the rest of the path stays the same.